A resumed Claude Code conversation in VS Code can come back without plan mode even though it ended in the **Plan** permission mode. Four configurations add a condition: `permissions.denyInsteadOfPrompting` is turned on, a deny rule takes away the `ExitPlanMode` tool, you have set `claudeCode.claudeProcessWrapper`, or the extension picks the starting mode from an earlier conversation's selection or from `claudeCode.initialPermissionMode`. With any one of them, plan mode returns only when your switch into it was made in VS Code extension version 2.1.335 or newer.